Error responses from `DELETE /v1/user_profiles/{id}`, the Claude API call that deletes an end customer's user profile, each point to a next move:

* **Server error:** Send the delete again.
* **`404` on that retry:** The first attempt went through, and the profile is gone.
* **`400`:** The profile might still be attached to a workspace that hasn't been archived. Follow the error message, which can also give a time to wait before you retry.